**`output_config` carries the revised task budget**

`output_config` is the top-level Messages API field where `task_budget`, Claude's beta advisory token total for an agentic loop, is set. Sending a different `task_budget` there on the next request changes the budget partway through a task. In Python, with the `task-budgets-2026-03-13` header still included, the replacement value can look like this:

```python
output_config = {
    "effort": "high",
    "task_budget": {"type": "tokens", "total": 128000},
}
```

Java and PHP spell the fields `outputConfig` and `taskBudget`; C# and Go spell them `OutputConfig` and `TaskBudget`. A changed value won't match prompt cache entries created under the old one.